After a subscriber cancels a Claude Max, Ultra, or Team plan, or receives a refund for it, no further monthly allotment of API credits arrives. What has already been granted isn't taken away early, and the subscriber can go on spending it up to its expiry, which falls at the close of the billing cycle. This rule covers the monthly API credits included with those three plans, which aren't purchased.